Luis, a freelance mobile developer, wants to decide which model looks things up on the web during his coding sessions. Switching his whole session's model before every lookup is not something he wants to keep doing.

Claude Code v2.1.349 or later has a separate control. The environment variable `CLAUDE_CODE_WEB_SEARCH_MODEL` names the model that runs searches for WebSearch, Claude Code's web search tool, and summarizes the results in local sessions. It accepts three kinds of value: an alias such as `sonnet`, a full model ID, or `inherit`, which uses the model that requested the search.

```bash
export CLAUDE_CODE_WEB_SEARCH_MODEL=sonnet
claude
```

If Luis wants the searching done by whichever model asked for it, he sets `inherit` instead. One restriction applies either way: Claude Code ignores a model that the `availableModels` setting blocks, so the variable cannot be used to get around that setting.